For security reasons, one demo connector in the Claude marketplace on claude.com restricts where its documents can come from: only PDFs at a limited set of allowed URLs are rendered. The example named on the listing is arxiv.org. That connector is PDF Viewer, whose short description reads "Demo PDF viewer that renders PDFs from allowed URLs like arxiv.org". The listing also describes the viewer as interactive.